# Worked example: an evening task on a cluster

Priya wants Claude Code to refactor a project on a computing cluster while her laptop is closed. She uses a Claude Desktop SSH session, which runs Claude Code on the remote machine.

**Choosing the host.** Her usual address, `priya@cluster.example.com`, leads to several login nodes. She saves `priya@login2.example.com` in the **SSH host** field instead, so that Desktop reconnects to the node that is running the task.

**Preventing approval stops.** Before starting the session, she confirms that the node has Claude Code v2.1.319 or later, then sets `permissions.denyInsteadOfPrompting` to `true` in the node's `~/.claude/settings.json`. Claude Code will now deny steps that need her approval.

**Starting the session.** Priya skips the worktree. Desktop will be disconnected for part of the run, and edits in a worktree can fail in that state.

**Coming back.** She opens the task's SSH session in Desktop. Had the task stopped early, for example with `Claude Code on <host> stopped when its sign-in ended`, she would select **Try again** or send a message. Had the session shown `Claude can’t edit files`, she would start a new session. This time the work is complete.

**Cleaning up.** She deletes the `permissions.denyInsteadOfPrompting` key, because until it's gone Claude Code keeps denying those steps and leaves out its question and plan tools. The finished session still holds memory on the node, so she archives it while Desktop is connected. She also turns on **Archive inactive sessions**, which has Desktop archive old sessions for her.